Where can a developer run Claude Opus 5.6 besides the Claude API? Five more platforms carry it. Amazon Bedrock (bedrock-runtime) and Claude Platform on AWS account for two. Claude Models on Google Cloud accounts for another two, since it comes in a Google managed version and an Anthropic managed version. The fifth is Microsoft Foundry, where the choice of hosting option matters: the model works there only with the option named **Hosted on Anthropic**.